**Giving a product team Linear, Notion and Sentry in Claude Desktop**

Priya runs IT for a software company whose engineers keep pasting tickets, wiki pages and error reports into Claude Desktop by hand. She expects to create an OAuth app at each of three vendors, but none of them needs one. She can add each as a managed MCP server, a remote server that an administrator configures for users. On the **Connectors** page of the Enterprise Admin Console, she chooses **Add → Blank**, picks the **Streamable HTTP** transport, enters the URL, and sets **OAuth** to **Auto-register (dynamic client registration)**.

| Server | URL |
| - | - |
| Linear | `https://mcp.linear.app/mcp` |
| Notion | `https://mcp.notion.com/mcp` |
| Sentry | `https://mcp.sentry.dev/mcp` |

Priya registers nothing at Linear, Notion or Sentry. With dynamic client registration, Claude Desktop registers itself as a client on each device when the user first signs in.